The product manager of a pet-sitting app files a ticket whenever she needs an old project space retired or its settings changed, and an engineer then sends the API request by hand. No code is needed for this. On Claude Platform on AWS, those spaces are workspaces, and two consoles manage them in addition to the API. The AWS Console can create, update or archive a workspace. The Claude Console offers the same three operations, on the condition that the user has the Admin role. Encryption keys can be registered and attached in the Claude Console as well.

The API remains available for automation: `POST /v1/organizations/workspaces` requires the `CreateWorkspace` IAM action, `POST /v1/organizations/workspaces/{id}` requires `UpdateWorkspace`, and `POST /v1/organizations/workspaces/{id}/archive` requires `ArchiveWorkspace`. For her occasional changes, either console replaces the ticket.